**Natural-language use of IFTTT in Claude**

The IFTTT listing in the Claude marketplace says that simple natural language is how users direct the integration, and that they do so directly from the chat. It names three uses: having Claude handle repetitive tasks, having it sync data between productivity apps, and having it control smart home devices. The listing presents these as ways for Claude to save the user time.